So that a user has time to finish in the browser, Claude Code 2.1.288 holds a tool call after an MCP URL prompt until the user chooses "I'm done, continue". This wait applies to MCP servers that are unable to report when the user has finished. A different situation arises when a server requests additional OAuth scope in the middle of a tool call, and for that case the release added a re-authenticate prompt.